One Claude Desktop SSH connection from a Windows device using the OpenSSH client consists of several sign-ins: two or more at each connect or reconnect, plus another for every terminal. All connections from that device have to arrive at the same machine. Where traffic for one host is spread across several machines, the components to configure for this are the load balancer and round-robin DNS.